# Timeline: the first run of a Claude for Manufacturing dashboard

This sequence follows the Claude for Manufacturing plugin's live-dashboard rules on the run that creates a site's Operations Command Center.

**1. Search.** No run assumes it is the first, since scheduled sessions start fresh with no memory. The skill tries to `read` any URL on the `## Dashboards` line of the Open work page. Lacking a working URL, it uses `list` to match the fixed title exactly, and a match would be written back to that line. Creation proceeds only after both checks find nothing.

**2. Publish.** The page goes out before any record is written, because the database belongs to the artifact and cannot receive data until the artifact exists. This call carries `capabilities: {db: {}}`, which provides storage for records rather than read access for the page. Updates omit `capabilities` so the page keeps what it has.

**3. Write.** The skill sends its records with `batch` against the new URL.

**4. Back-fill.** If the exports span several production days, each day gets a record so that the trend starts with history. Full coverage requires that the planning, production output and downtime exports all hold the day and that each export's window extends past the day's end. A partly covered day is still stored, marked `data_complete: false` with its gaps named, and appears as a gap instead of a low day.

**5. Report.** The output closes with *Created* and the URL. Later runs close with *Updated* and the URL, or with the fallback sentence. On the Quality Register, a sensitivity line comes after.

Later runs reverse the order of steps 2 and 3: `read`, `query`, `set`, then compute and publish, so a failed publish leaves the history stored for the next run.